google-docs-research-synthesis is a skill in Google Docs Skills - Automations.app, the Claude marketplace plugin made by Automations.app. The plugin's listing says that it synthesizes sources into a research memo in Google Docs. Two features of the memo are named in that description: it has evidence links, and it is clear about uncertainty.